`PROXY_IMAGE` and `TUNNEL_CLIENT_IMAGE` are the settings in `.env` to update when preparing a Docker Compose upgrade of a Claude Enterprise MCP tunnel. Handle each image separately. If you already rebuilt it on the new release and pinned it, keep it. For any other image, set the new digest. Use only digests that you verified or built, because the daily renewal also runs the image in `PROXY_IMAGE`.